**Q: I keep seeing UST listed as a Claude customer. What kind of company is it?**

UST is a global digital transformation company. It builds and runs technology for banks, telecoms, healthcare organizations, and manufacturers around the world. The UST case study on claude.com places the company's work at the intersection of software and the physical world, where UST takes on its clients' hardest problems. Three examples it gives are silicon validation, network operations, and claims processing. Those areas line up with where UST uses Claude: checking chips on its own hardware validation platform, predicting cellular network failures for telecom clients, and organizing claims and care data for healthcare clients.